**Q: Our support team's schedule changes a few times a year and I'd love to stop editing it by hand. How are business hours managed in the Zoom Contact Center API?**

Business hours fall under the Operating Hours tag of the Zoom Contact Center API, which provides list, create, get, update and delete operations on two paths. The collection path `/contact_center/business_hours` takes GET to list business hours and POST to create them. The path with an ID, `/contact_center/business_hours/{businessHourId}`, takes GET, PATCH and DELETE. For a schedule change, the PATCH operation `businessHourUpdate` is the one that updates existing business hours.

```
GET    /contact_center/business_hours                    listBusinessHours
POST   /contact_center/business_hours                    businessHourCreate
GET    /contact_center/business_hours/{businessHourId}   getABusinessHour
PATCH  /contact_center/business_hours/{businessHourId}   businessHourUpdate
DELETE /contact_center/business_hours/{businessHourId}   businessHourDelete
```